**What kinds of Android apps does the Zoom plugin for Claude have in mind for the Video SDK?**

Five kinds. The Zoom plugin is a Claude plugin for planning, building and debugging Zoom integrations, and it lives under `partner-built/zoom-plugin` in Anthropic's knowledge-work-plugins GitHub repository. Its `video-sdk` skill includes a file of high-level Android scenarios for the Zoom Video SDK, numbered in this order:

1. Telehealth mobile room
2. Creator live session app
3. Support escalation with media
4. Field operations collaboration
5. Education small-group Android client

Each scenario is a short outline of two points describing what the app does. The file is `partner-built/zoom-plugin/skills/video-sdk/android/scenarios/high-level-scenarios.md`.